A procurement officer at a large university is tired of reopening contract talks whenever a vendor ships a new product that faculty and students want. He asks whether any school has looked for a different arrangement with an AI provider. Jeff Rubin, Chief Digital Officer at Syracuse University, said Syracuse was working with Anthropic on a consumption-based licensing model, meaning one tied to usage. The aim was that the entire university could use whatever Anthropic releases without having to renegotiate each time something new comes out. Rubin described this as work in progress at the time of Anthropic's Q&A, not a finished agreement. He mentioned it alongside the Claude Code pilot for IT staff, since Claude Code was the community's top daily request.